An inventory bot for a warehouse looks up stock levels with tools. Its developer had stopped empty conversation recaps by supplying a prompt that says "Do not call any tools while writing this summary; respond with text only." Now she is moving the bot to a message thread and plans to copy that prompt across.

The recaps come from threshold compaction, a beta Claude API feature that summarizes older context once input tokens reach a trigger. When a request defines `tools`, the model occasionally calls one during summarization, leaving a `compaction` block with `content: null`. Her prompt prevented this through the `instructions` parameter.

That fix doesn't carry over. A message thread doesn't accept `instructions`, so a custom no-tools summarization prompt cannot be set that way. Anthropic's guidance for this case is titled "When a thread gets no summary", and she should follow it for the thread version.